**We already use Savri for our site stats. If I hook it up to Claude, can Claude only look at numbers, or can it actually change things too?**

It can do both. The Savri Claude Connector exposes 15 tools. On the reading side, Claude can pull your Savri traffic data: visitors, pageviews, top pages, referrers, countries, goals and funnels. On the writing side, Claude can create or delete conversion goals and funnels directly from chat, so you could ask for a new goal in the same conversation where you check your top pages. Savri's listing says that read and write scopes are granted separately at consent time.